Should a new class spell its abbreviation in full capitals or capitalize only the first letter? Mei, a student making her first contribution to the Anthropic SDK for Python, has to settle this before naming something public.

`REVIEW.md` in anthropics/anthropic-sdk-python treats a word in the wrong case as an Important finding when it appears in a new hand-written public name, parameter or option. For PascalCase and camelCase it gives two rules. An initialism must be in capitals, as in `APIKey` and `UserID`, unless it starts a camelCase name. A product name that isn't an initialism must keep its capitals, as in `GitLab`.

Some names are exempt. Reviewers do not flag the case when the name overrides or implements an existing one, or when it is the same option on another client. Mei's name is new and meets neither exemption, so her initialism goes in capitals.